**Q: New to Claude Code hooks. Which one lets me look at what Claude is about to do and say yes or no before it happens?**

That is PreToolUse. Hooks are handlers, such as shell commands or HTTP endpoints, that Claude Code runs automatically at specific points in a session. The PreToolUse event fires after Claude has created the parameters for a tool call and before the call is processed. Your handler can inspect the planned action through input fields that include `tool_name` and `tool_input`.

PreToolUse decision control offers four outcomes: allow, deny, ask, or defer the tool call. The event runs only when Claude calls a tool, so it doesn't fire for `EndConversation`, for shell commands injected while a skill loads, or, by default, for files referenced with `@` in a prompt.